**`query` in TypeScript: printing the running cost (Claude Agent SDK)**

`query`, imported from `@anthropic-ai/claude-agent-sdk`, yields a stream of messages that TypeScript code reads with `for await`. Messages whose `type` is `"result"` carry `total_cost_usd`, the estimated running cost of the call. The loop belongs inside a try/catch, because a single-shot `query()` throws after yielding an error result. The printed figure is a client-side estimate, not billing data.

```typescript
import { query } from "@anthropic-ai/claude-agent-sdk";

try {
  for await (const message of query({ prompt: "Summarize this project" })) {
    if (message.type === "result") {
      console.log(message.total_cost_usd);
    }
  }
} catch (error) {
  console.error(`Session ended with an error: ${error}`);
}
```